**Four risks to weigh before sending a demand**

Does sending a demand letter without first tendering the matter to the insurer waive coverage? That is one of four risks counsel are asked to weigh before drafting. The others are harm to reputation should the dispute go public, the chance that the letter establishes a pattern affecting other matters, and regulatory or disclosure consequences, for instance the dispute becoming a 10-Q item. Anthropic's claude-for-legal repository groups these under "Downside tolerance," one of the strategic questions in its `/demand-intake` skill.